A marathon training planner has Claude reason at length about a runner's mileage on the first turn. To tidy up, the app later rewrites the runner's opening message and adds a weather tool, and the developer wonders whether that early reasoning still counts.

Preserved thinking on Claude Platform sets the rule. Thinking blocks hold the work Claude does on a problem before it writes its answer. Claude uses blocks from earlier turns only when two conditions hold: the current model can read them, and nothing before them has changed. "Before them" covers the system prompt, the tools and earlier messages.

Either edit breaks the second condition, so Claude stops using the mileage reasoning. The app should leave everything preceding the block untouched, and stay on a model that can read the block.